An online furniture store has a TypeScript storefront, a Go inventory service and a Ruby admin panel. All three are moving from Amazon Bedrock to the Anthropic-operated offering billed through AWS, and each team asks which client to use.

Claude Platform on AWS has its own SDK client, `AnthropicAWS`, which is in beta. Its name varies by language:

| Language | Client |
| --- | --- |
| TypeScript | `AnthropicAws` |
| C# | `AnthropicAwsClient` |
| Go | `anthropicaws.NewClient()` |
| Java | `AwsBackend` |
| PHP | `Anthropic\Aws\Client` |
| Ruby | `Anthropic::AWSClient` |
| Rust | `aws::Client` |

The storefront takes `AnthropicAws`, the inventory service calls `anthropicaws.NewClient()`, and the admin panel uses `Anthropic::AWSClient`. Capitalization differs between languages and should be copied exactly.

Code that stays on Amazon Bedrock keeps its Bedrock client: `AnthropicBedrockMantle` for `bedrock-mantle`, and `AnthropicBedrock` or the Bedrock SDK for `bedrock-runtime`.